**Q: Does the Zoom plugin for Claude have anything on changing how the embedded web meeting UI looks?**

Yes. The Zoom plugin, a partner-built Claude plugin in the GitHub repository anthropics/knowledge-work-plugins, includes a web reference under its meeting-sdk skill titled "Web Component View: UI Customization and Limitations." The file is `partner-built/zoom-plugin/skills/meeting-sdk/web/references/component-view-ui-customization.md`.

It addresses common questions such as these:

- "How do I hide meeting info / passcode / invite URL?"
- "How do I remove Participants / Audio / Video / Share buttons?"
- "Can I fully customize the Meeting SDK UI?"

As the title indicates, it describes both the customization options in the Zoom Meeting SDK's web Component View and the limits of what those options can control.